# How to start Zoom User Authorization OAuth in an Express app

User Authorization OAuth is the Zoom flow for a SaaS app that acts on behalf of other Zoom users. The OAuth flows guide in the partner-built Zoom plugin, part of Anthropic's knowledge-work-plugins repository, begins its implementation with a route that sends the user's browser to Zoom.

**1. Create a `state` value.** This is a random string that the app will expect back from Zoom. The example produces it with `crypto.randomBytes(16).toString('hex')` and saves it in `req.session.oauthState`.

**2. Build the authorization URL.** Start from `https://zoom.us/oauth/authorize` and add four query parameters: `response_type` set to `code`, `client_id` read from `ZOOM_CLIENT_ID`, `redirect_uri` read from `ZOOM_REDIRECT_URL`, and `state`.

**3. Redirect the user.**

```javascript
const express = require('express');
const crypto = require('crypto');

app.get('/auth', (req, res) => {
  const state = crypto.randomBytes(16).toString('hex');
  req.session.oauthState = state; // Store for verification

  const authURL = new URL('https://zoom.us/oauth/authorize');
  authURL.searchParams.set('response_type', 'code');
  authURL.searchParams.set('client_id', process.env.ZOOM_CLIENT_ID);
  authURL.searchParams.set('redirect_uri', process.env.ZOOM_REDIRECT_URL);
  authURL.searchParams.set('state', state);

  res.redirect(authURL.toString());
});
```

**4. Verify `state` on the way back.** After the user clicks "Allow", Zoom sends the browser to the redirect URI, which the example handles in a `/callback` route. That route rejects any request whose `state` differs from the stored one:

```javascript
if (state !== req.session.oauthState) {
  return res.status(403).send('Invalid state parameter');
}
```

The guide attaches two warnings to these steps. It treats `state` as required, because the check prevents CSRF (cross-site request forgery) attacks. It also says the redirect URI, which has to agree with the marketplace app configuration, must match exactly, down to the trailing slash, the protocol and the port.